In a pull request for a marathon results tracker, a helper named `loadTools` connects to an MCP (Model Context Protocol) server, converts its tools, closes the connection on return and passes the list upward. The reviewer blocks the merge. With the Anthropic Go SDK, the session given to `mcp.NewBetaTool(mcpTool, session)` has to stay open until the beta tool runner, the SDK's automatic loop for Claude's tool calls, is done. The helper closes it before the run has even begun.

The SDK's sample defers the close directly after connecting:

```go
session, err := mcpClient.Connect(ctx, &mcpsdk.CommandTransport{Command: exec.Command("mcp-server")}, nil)
if err != nil { log.Fatal(err) }
defer session.Close() // keep it open until the runner is done
```

The fix for the tracker is to connect in the function that also runs the runner, so the deferred `Close()` fires only afterward. `mcpClient` comes from `mcpsdk.NewClient` in `github.com/modelcontextprotocol/go-sdk/mcp`.